45 CFR 46.103(a) is a Department of Health and Human Services (DHHS) regulation named in Section 8.4.2 of the NIH/FDA protocol template bundled with Anthropic's clinical-trial-protocol skill. The template states that it requires institutions to promptly report any unanticipated problems to the Office for Human Research Protections (OHRP). The condition the template attaches is that the research is covered by an assurance approved for federal wide use by OHRP.